# Troubleshooting: every Read call is denied under `dontAsk`

**Applies to:** agents on the Claude Agent SDK for Python configured like the Claude Cookbook's scheduled repository reviewer.

**Symptom.** The reviewer runs with `cwd=str(repo)`, its own `system_prompt`, a pinned `model`, the tools Read, Glob and Grep, and `permission_mode="dontAsk"`. It sits inside the repository, yet each read is denied, and no prompt appears.

**Why no prompt appears.** `dontAsk` never asks for permission. A call that `allowed_tools` has not pre-approved is denied.

**Cause to check.** Count the leading slashes in the rendered Read rule. A rule with one leading slash anchors at the settings source instead of the filesystem root. It matches nothing, and every read is then denied.

**Fix.** Put a slash in front of the absolute repository path:

```python
allowed_tools=[f"Read(/{repo}/**)", "Glob", "Grep"],
```

Since `repo` is absolute and already begins with `/`, the result begins with `//`. For a repository at `/srv/app`:

| Rendered rule | Anchors at | Result under `dontAsk` |
|---|---|---|
| `Read(//srv/app/**)` | filesystem root | reads in the repository are approved |
| `Read(/srv/app/**)` | settings source | nothing matches, all reads denied |

The doubled slash is intentional and should survive any cleanup of the string.

**Denials that are not bugs.** Reads of the service directory, which holds the env and session files, are supposed to fail. When a caller passes `service_dir`, the reviewer adds a block rule written in the same style:

```python
if service_dir is not None:
    options.disallowed_tools = [f"Read(/{service_dir}/**)"]
```

The reviewer's `PreToolUse` hook, a callback that denies paths outside the repository, already refuses those reads. The `disallowed_tools` rule stands beside it as an independent second layer.